Two values can exist on a Slack channel without protecting its `slch_` ID in the Claude Tag API (beta, Claude Enterprise only): the model that a code channel starts with, and a reply mode that a person picked in Slack, even one visible in a read. Neither counts as stored. A channel that began with no settings, such as through adding Claude in Slack, and has gained no stored setting or attached Bundle is eligible for replacement. Setting it up again in claude.ai while read-only mode is off can then replace its record, leaving the old ID returning `404`.